**`--continue`, `-c` (Claude Code CLI)**

`--continue`, short form `-c`, loads the most recent conversation in the current directory. The candidates include finished background sessions and sessions that added this directory with `/add-dir`. Three kinds are skipped: sessions created with `claude -p`, sessions created with the Agent SDK, and sessions whose first prompt was `/loop`. Combining the flag with `-p` includes them.

```bash
claude --continue
claude -p --continue "query"
```